**How do I get rid of just one chat in the Claude app?**

Suppose a user has finished with a particular chat and wants it removed without touching any others. The user opens that chat first, then looks to the top of the screen, where its name is displayed. Clicking the name brings up options for the conversation, and the one that removes it is labeled "Delete".